**Finding the session behind a work item**

To learn which session a Claude API self-hosted work item concerns, look for the nested object that has `type: "session"`. The `id` beside it is the session identifier, in a form like `session_...`, and it differs from the work item's own top-level `id` (`work_...`). That nested object is a `BetaSessionWorkData`. It describes the work to carry out and sits in the `data` field of the beta `BetaSelfHostedWork` object.